Priya is building an internal form at a design agency where staff choose a client name for each Claude project. She wants the dropdown filled from the approved choices rather than typed by hand, and she needs to know what order they arrive in.

In the Claude API's beta organization endpoints, the label is a project tag key and its approved choices are the values on that key's list. List Project Tag Values returns them:

```
GET /v1/organizations/apps/project_tag_keys/{project_tag_key_id}/values
```

The values come back ordered by their lower-case form, so capitalization does not split the ordering: "acme" precedes "Zenith" because both are compared in lower case. The call applies to keys that have a list. For a key that accepts any value, the API does not list values, and the documented error is `tag_key_not_list` (HTTP 400).